**75% or 53%: the cost of an assumed performance value**

With availability at 0.78 and quality at 0.96, OEE comes to 75% if unknown performance is treated as 1.0, but only 53% if real performance was 0.71. The higher figure passes for a decent day while resting on a number that nobody measured. The case is hypothetical, a plant without routing standards and so without a computable performance, and it appears in `reference/oee.md` of the `daily-production-report` skill in Anthropic's Claude for Manufacturing plugin as a warning against substituting 1.0.